The operations lead at a bike-share company is writing a runbook for its maintenance-dispatch agent and needs a list of everything that can cut off slow work. The agent runs on a self-hosted Claude Managed Agents server, where four timeouts sit under `limits` in the YAML settings file:

| Setting | Default | What it covers |
| --- | --- | --- |
| `limits.model_call_timeout` | `20m` | One model call, retries included |
| `limits.stream_idle_timeout` | `5m` | A model response that delivers nothing |
| `limits.mcp_call_timeout` | `4m` | One MCP tool call |
| `limits.event_stream_idle_timeout` | `10m` | A client's event stream with no events |

Two of them concern the model, one concerns MCP tools, and one concerns the client that is watching the session. To change a value, the lead edits `compose.config.yaml` on Docker Compose, or the Helm chart's `server.config` value on Kubernetes, and then restarts the servers.